**Skipping the checklist or setting a version for a demand draft**

A user who has already run and documented the pre-draft checklist separately can bypass it with `--skip-gate`. The bypass is logged, and it is meant for that situation only. A user who wants a particular version number can pass `--version=N`, which produces `draft-vN.docx` in place of the default, the next number in sequence. These are the two flags of `/demand-draft`, the demand-letter drafting command in the litigation-legal plugin of Anthropic's claude-for-legal repository.